**Decision guide: which Claude Cowork feature fits repeated prototyping?**

After a first clickable HTML prototype, Claude Cowork offers several ways to avoid redoing work. Choose by what you find yourself repeating.

| What you keep redoing | What to use |
|---|---|
| Reattaching the library and conventions | A Cowork project |
| Restating naming and interaction rules | A customized skill |
| Requesting a rebuild after spec edits | A scheduled task |
| Pasting the link into the project doc | The Google Drive connector |

**A Cowork project** suits people who prototype regularly. Create it from the working folder that holds your spec, library export and tokens, and your component library and conventions stay attached.

**A customized skill** is the choice once you have a build you would actually put in front of a participant. The Design plugin's `/design-handoff` skill is a generic starting point, and your version can add component naming, data fixtures, interaction conventions and the wrapper page your prototypes always sit in:

```
Make what we've done in this task so far into a skill, or edit the /design-handoff skill with my feedback.
```

**A scheduled task** makes the prototype follow the spec without a request. Type `/schedule` in the prompt, or open Scheduled in the Cowork sidebar, and have the customized skill rebuild each morning from whatever is in the folder:

```
/schedule Weekdays at 7am, check Prototypes/Invite-Flow for changes and re-run /design-handoff, rebuilding prototype/index.html and bumping the version stamp.
```

**The Google Drive connector** is optional in this workflow. Add it when Cowork should read the flow description and write the prototype link back to the project doc.